**The AI Video Enhancer Studio plugin uploads my footage to a cloud server for processing, right?**

Not according to its listing in the Claude marketplace, which says of the plugin: "Runs locally on your files." AI Video Enhancer Studio is described there as working on your own Windows PC, with the video processing done on an NVIDIA RTX GPU. Your AI agent operates the software, and the upscaling, stabilizing, denoising and frame-rate conversion happen on that machine. The setup that the listing describes therefore has two hardware and system conditions: the computer runs Windows, and its graphics processor is an NVIDIA RTX model.